Users of a budgeting chat app complain that Claude rebuilds their spending table for every follow-up question. The app uses the Claude API's code execution tool but starts a new container each time. Passing the container ID from a previous response in the `container` parameter reuses that container and keeps created files between requests.

In the Python SDK, with `client` as an `anthropic.Anthropic()` client and `response1` as the earlier response:

```python
response2 = client.messages.create(
    container=response1.container.id,
    model="claude-opus-5-6",
    max_tokens=4096,
    messages=[{"role": "user", "content": "Total the rows in '/tmp/spending.csv'"}],
    tools=[{"type": "code_execution_20250825", "name": "code_execution"}],
)
```

This version preserves files. With `code_execution_20260120` or later and programmatic tool calling (calling tools from within the sandbox), the Python interpreter state persists as well. Claude Haiku 4.5 accepts the newer versions, but neither programmatic tool calling nor REPL state persistence is available there.